Language coverage for Claude Models on Google Cloud (Anthropic managed) spans eight SDKs: Python, TypeScript, Go, C#, Java, PHP, Ruby and Rust. Every one of these clients is in beta. The `ant` CLI, a command-line tool, works with the platform too and has no client object to construct. Before any of them is used, first-time setup calls for a Marketplace subscription, two services enabled and an Anthropic organization.